**Annotated settings: an egress gateway in self-hosted Claude Managed Agents**

A vault credential of type `environment_variable` works on a self-hosted Claude Managed Agents server only with the egress gateway, through which sandboxes reach public hosts. The table shows one deployment's settings. The paths, the addresses other than `:8410`, and the second header name are examples.

| Setting | Value |
| --- | --- |
| `egress.gateway_enabled` | `true` |
| `egress.gateway_key_file` | `/etc/cma/gateway.key` |
| `egress.ca_cert_file` | `/etc/cma/gateway-ca.pem` |
| `egress.gateway_proxy_address` | `gateway.example.com:3128` |
| `egress.gateway_listen` | `:8410` |
| `egress.allowed_hostnames` | `api.example.com`, `files.example.com:8443` |
| `egress.swap_header_names` | `Authorization`, `X-Api-Key` |

**Row 1.** The default is `false`. With the gateway off, the presence of any other row keeps the server from starting.

**Rows 2 and 3.** Both are required. The first file contains the key that the gateway presents to the server, and the second is the PEM certificate of the gateway's certificate authority.

**Rows 4 and 5.** These addresses serve different parties. Sandboxes use the proxy address, a required `host:port` with no default, to reach the gateway's proxy port. The listen address belongs to the server's second listener, which serves only the gateway. The value shown is the default, and it listens on every interface.

**Row 6.** Entries are exact public hostnames. `api.example.com` has no port, so it allows 443 for `https` URLs and 80 for `http` URLs. `files.example.com:8443` allows 8443 alone. Don't carry this reading over to `mcp.allowed_hostnames`, where a host with no port is allowed on every port.

**Row 7.** The gateway can put a credential's value in these request headers only. `Authorization` is written out because a custom list replaces the default, which is `Authorization` alone.